`resumption` and `server_timeout_minutes` arrived in the Anthropic Go SDK (anthropic-sdk-go) with version 2.27.0, released on 2026-12-22. Enabling `resumption` while sending the `resumption-2026-10-08` beta continues a response that stopped at a limit. The `server_timeout_minutes` setting decides how long the server works on a request. The same release turned `stop_details` into a union in the beta types, which means Go code has to check which type it holds before reading the fields of a refusal.